**Changing one multiagent setting without resending the others**

A developer who wants to adjust only `workflows` on an agent in Claude Managed Agents, which is in beta, doesn't have to repeat the stored `subagents` settings in the request. Settings left out survive the update, whether they sit directly in the `multiagent` block or are nested within `subagents` or `workflows`. This merging has one condition: both sides, the block already saved on the agent and the block in the update request, must use the type `multiagent_20261001`.